**Q: When Claude Code's cloud review finishes on my pull request, can it leave the results on GitHub? And would that count as an approval?**

It can leave a comment, but that comment is neither a review nor an approval. Ultrareview, Claude Code's research preview cloud code review that you start with `/code-review ultra`, can post its finished findings on Claude Code v2.1.227 or later when it reviews a pull request on `github.com`. If you choose to post, the findings arrive as one plain comment from your own GitHub account, ending with a "Generated by Claude Code" note.

Posting applies only to pull request reviews. When ultrareview reviews a branch, Claude Code shows the findings in your session and nowhere else.